**What is the stakeholder-summary skill in claude-for-legal actually for?**

It turns a completed contract review into something a business owner will read. The skill belongs to the commercial-legal plugin in Anthropic's claude-for-legal GitHub repository, and its description calls the output "not a legal memo" but a two-minute answer to "can I sign this and what do I need to know." The person who asked for the contract wants three things answered: whether they can sign it, what the catch is, and what they need to do. The skill starts from a review that is already finished and rewrites it around those three questions. As with every output of the plugin, the result is a draft for attorney review rather than a legal conclusion.